**Q: Does Anthropic's knowledge-work-plugins repo have anything for debugging Zoom webhooks?**

Yes. The partner-built folder of the `anthropics/knowledge-work-plugins` GitHub repository contains the Zoom plugin, a Claude plugin for planning, building and debugging Zoom integrations. Its webhooks skill has a "Common Issues" troubleshooting guide at `partner-built/zoom-plugin/skills/webhooks/troubleshooting/common-issues.md`.

The guide offers quick diagnostics for three Zoom Webhooks problems:

- signature verification failures, which show up as a 401 or "Invalid signature"
- timeouts, retries and duplicate events, where the same event gets processed multiple times
- URL validation failures, which prevent you from enabling the endpoint in Zoom Marketplace

Each problem comes with causes or a symptom, followed by a fix.